Toggl Time Tracker is a plugin listed in the Claude marketplace. It connects time tracking in Toggl Track to Claude, and its listing summarizes it as "Track time and pull reports from Toggl Track — start/stop timers, log hours, weekly summaries". The plugin therefore covers three kinds of work: starting and stopping timers, logging hours, and producing summaries of a week's tracked time.